**When Claude keeps rediscovering the same fact**

Every morning, Lucía watches Claude Code spend a few minutes working out how her research lab's simulation scripts get launched. Yesterday it also built an export feature in a format her group had rejected in a meeting.

Both symptoms point to information Claude lacked going in. When Claude Code builds something different from what the user had in mind, or has to rediscover the same fact at the start of every session, the fix is to tell Claude what it can't see.

Lucía can put the meeting's decision in her prompt and write the launch steps in `CLAUDE.md`, an instruction file Claude reads. Before writing anything down, she asks whether Claude could find it by reading the code and whether it would actually go and look. If both answers are yes, she leaves it out.